A maximum of 500 epochs, early stopping and batches of 256 are the training settings for RNA velocity in the veloVI reference of the scvi-tools skill in Anthropic's bio-research plugin, written as `vae.train(max_epochs=500, early_stopping=True, batch_size=256)`. Training is then checked with `vae.history["elbo_train"].plot()`. Beforehand, the data is registered with `scvi.model.VELOVI.setup_anndata(adata, spliced_layer="spliced", unspliced_layer="unspliced")`, and the object `vae` is created by `vae = scvi.model.VELOVI(adata)`, the veloVI model class.